**When a blocked developer can spend again**

A developer who exhausts a weekly cap on a Thursday waits until Monday at 00:00 UTC, unless an admin raises the cap first. Someone over a monthly cap waits until the first of the next month, again at 00:00 UTC, and a daily cap turns over at the next 00:00 UTC. Waiting does not help under a `"0"` cap. These times are the reset schedule of Claude apps gateway spend limits.